**Rotating a leaked encryption key leaves one gap**

A person who holds your earlier encryption key and an old database backup can keep signing workers' tokens for self-hosted Claude Managed Agents, even after you rotated that key over a suspected leak. Closing the gap means replacing the signing key during the upgrade. The moment to do it is just after the database backup, with all servers stopped. Remove the stored key with `DELETE FROM store_config WHERE key = 'worker_token_key';`, and the new release generates a replacement at startup.